If you belong to a Claude Console organization that already has access to self-hosted Claude Managed Agents, sign in to the Claude Console and switch over to that organization. If none of your organizations has access, a request is needed first. The contact for requesting access to the self-hosted offering is your Anthropic account team.